A job runner that marks work complete as soon as a Claude Managed Agents session shows the status `idle` can close the job too soon. That status alone does not mean the turn has ended. The runner needs a second piece of information, taken from the events. It finds the most recent `session.status_idle` event and checks why the session stopped, continuing to read if the type is `requires_action`. The field holding that reason is `stop_reason`.